**Session coverage in the Compliance API, by product and place of execution**

Where a session ran largely determines how the Compliance API returns it. Two endpoint families exist for Claude Enterprise session transcripts, and one notable kind of session falls outside both.

The *local session endpoints* cover work done on a user's machine or inside a Claude add-in while the user is signed in with a Claude Enterprise account. Cowork and Claude Code on a laptop are the typical cases. Such a transcript records the requests made to Claude and what Claude returned; it is not a log of what took place on the device.

The *remote session endpoints* cover Cowork sessions that run in the cloud, Claude Tag sessions started in Slack, and sessions in the new projects experience. Readers of a remote transcript should keep two limits in mind: some messages that Claude received are left out, and a message with the `user` role may not have come from a person.

Claude Code cloud sessions are the gap. Despite running in the cloud, they are returned by neither family unless they belong to a project in the new projects experience. A Claude Code cloud scheduled task produces one such cloud session per run, so its runs are usually absent too. A run inside a new-experience project can be returned, and the `project_ids[]` filter is the relevant one.

Maturity also varies by product:

| Status | Products |
| --- | --- |
| Stable | Cowork, Claude Code, Claude for Microsoft 365 |
| Beta | Claude Science, Claude in Chrome, Claude Tag, the new projects experience, and the Claude add-ins for Google Docs, Google Sheets, and Google Slides |

A Claude Tag session is therefore remote and beta, while a desktop Claude Code session is local and stable.